Setting **Allowed hosts** to `*.amazonaws.com` on a Claude Tag federated AWS connection breaks requests to pages that accept no AWS credential, since Agent Proxy is unable to sign them. The error may describe the hostname as having no region. An admin opens the **Edit connection** dialog, lists only the service hosts that Claude needs, and adds the page's host as an allowed domain if Claude reports it as not allowed afterward. The affected public AWS pages are `checkip.amazonaws.com`, `ip-ranges.amazonaws.com`, and `awscli.amazonaws.com`.